**Can the Activity Feed show me who has been reading our Claude Tag configuration through the API?**

It can't. A `GET` request to the Claude Tag API (beta, Claude Enterprise organizations only) never records an Activity Feed event, so listing or reading Claude Tag data leaves no trace there.

Another kind of request is missing too: one that is refused before anything is stored. If your client tries a change and the API turns it away at that stage, the feed holds no event for the attempt. The feed's Claude Tag events describe changes, and they are recorded only while the Compliance API is on for your organization.